**One-Shot and Multi-Shot Prompting with Claude**

Instructions describe a task in the abstract, while an example shows the task already done. Giving Claude sample input/output pairs inside the prompt is called one-shot or multi-shot prompting, and it ranks among the most effective prompt engineering techniques. Each pair holds a sample input and the response that should come back for it, and Claude uses those pairs to guide its own responses.

Multi-shot prompting is the version that supplies several examples. It suits tricky scenarios. A typical one is sentiment analysis, where Claude is asked to label tweets as positive or negative and some of the tweets are sarcastic, so their wording points one way and their meaning points the other.

Three kinds of work benefit most from examples in a Claude prompt:

1. **Corner cases.** An unusual or edge scenario can be captured directly by showing an input of that kind next to its correct answer.
2. **Complex output formats.** When the response has to follow a specific JSON structure, a filled-in sample defines that structure.
3. **A standard of quality.** A sample response shows Claude exactly what "good" output looks like for the task.

In practice, one-shot and multi-shot prompting are the tools to reach for in two situations: when the outputs from Claude need to be consistent and well formatted, and when tricky edge cases need to be handled reliably. A tweet classifier can need both, since every label should come back in the same form and sarcastic tweets should land in the right category.